**`.with_raw_response` in the `anthropic` Python SDK 1.x**

`.with_raw_response` results are read differently in the `anthropic` Python SDK 1.x than in 0.x. In async code, `parse()`, `json()`, `text()` and `read()` each need `await`. In sync and async code alike, the `.text` attribute becomes the method `.text()` and `.content` becomes `.read()`. Type annotations that name `LegacyAPIResponse` must be replaced. Below, `raw` is the result of an async `.with_raw_response` call:

```python
# 0.x
parsed = raw.parse()
text = raw.text
body = raw.content

# 1.x, async
parsed = await raw.parse()
text = await raw.text()
body = await raw.read()
```